# Checklist: connecting Claude Code GitLab CI/CD to Google Cloud's Agent Platform

Use this list before the first run of a Claude Code job (the GitLab CI/CD integration is in beta) on Google Cloud's Agent Platform. The goal is for GitLab CI jobs to impersonate a service account through Workload Identity Federation (WIF), so that they authenticate with no stored keys.

**The required end state**

- The Google Cloud project has Google Cloud's Agent Platform API enabled.
- WIF is configured to trust GitLab OIDC tokens.
- A dedicated service account exists and holds nothing beyond the required Agent Platform roles.

**Steps in Google Cloud**

1. Enable the IAM Credentials API, the STS API and Google Cloud's Agent Platform API.
2. Create a Workload Identity Pool, along with a provider for GitLab OIDC.
3. Create the dedicated service account and give it the Agent Platform roles.
4. Allow the WIF principal to impersonate that service account.

**Variables in GitLab**

Add these under **Settings** → **CI/CD** → **Variables**:

| Variable | Value |
| --- | --- |
| `GCP_WORKLOAD_IDENTITY_PROVIDER` | Resource name of the provider from step 2 |
| `GCP_SERVICE_ACCOUNT` | Email of the service account from step 3 |
| `GCP_PROJECT_ID` | ID of the Google Cloud project |

The provider name starts at `projects/` and omits the `//iam.googleapis.com/` prefix. A correctly formed value looks like `projects/123456789/locations/global/workloadIdentityPools/my-pool/providers/my-provider`. The Agent Platform job example additionally requires `CLOUD_ML_REGION`, the platform region, for example `us-east5`.